**Token counts on `claude_code.llm_request` across attempts**

The `claude_code.llm_request` span in Claude Code's beta tracing covers one model request, including its retries. From Claude Code v2.1.349, when several `api_request` events are logged for that request's attempts, each token count on the span is the sum across those events. Attributes such as `input_tokens` and `output_tokens` then reflect all of the logged events together.